Claude Fable 5.2 and Claude Mythos 5.2 are both Covered Models, and both require 30-day data retention. They aren't available under legacy zero data retention, known as Legacy ZDR, unless Anthropic expressly authorizes it. The retention period and the Legacy ZDR restriction are the same for the two models, even though Claude Fable 5.2 is open to all Claude API customers and Claude Mythos 5.2 is limited to verified organizations.